Small documents reach the agent every time, yet a shipbuilder's engineering portal rejects thick equipment handbooks at the company gateway, or cuts them off partway when the shipyard's connection is slow. Behind that gateway is a self-hosted Claude Managed Agents server.

The handbooks travel through the Files API, a preview feature on self-hosted servers, and uploads use `POST /v1/files` with the `self-hosted-files-2026-12-09` beta. Any proxy in front of the server must allow large, slow uploads on that route. Two limits match these symptoms:

- **Body size:** allow 500 MB request bodies.
- **Duration:** allow requests that last 50 minutes.

The portal's developer should raise both limits on the gateway for `POST /v1/files`. The same route also needs buffering turned off and an idle timeout longer than 10 minutes.